Dana, an operations lead, remembers a project label called `campaign` that her team retired last year. She pulls the list of label names from Claude to confirm when it was shelved, but it isn't in the results.

List Project Tag Keys in the Claude Admin API leaves archived tag keys out by default. Its optional boolean query parameter `include_archived` controls whether they are returned, and it defaults to `false`. Setting it to `true` includes the archived keys:

```bash
curl "https://api.anthropic.com/v1/organizations/apps/project_tag_keys?include_archived=true" \
    -H 'anthropic-version: 2026-10-21' \
    -H 'anthropic-beta: ce-project-tags-2026-10-09' \
    -H "Authorization: Bearer $ANTHROPIC_API_KEY"
```

An archived key shows its archive time in `archived_at`. When Dana fetches later pages, she must keep the same `include_archived` value, or the request returns `400`. The API is in beta for eligible Claude Enterprise organizations and accepts an organization-level Admin API key with `read:project_tags`.